**Connecting a React component to Claude Desktop and handling tool results**

React developers building an MCP App (an app that Claude Desktop shows with a Model Context Protocol tool call) have the connection step done for them automatically by a hook, whereas vanilla JS code calls `app.connect()` itself. What remains is registering event handlers, which go inside the `onAppCreated` callback, where the `app` object is passed in. The hook that provides all this is `useApp`.

```javascript
import { useApp } from "@modelcontextprotocol/ext-apps/react";

function MyComponent() {
  const { app } = useApp({
    appInfo: { name: "My App", version: "1.0.0" },
    capabilities: {},
    onAppCreated: (app) => {
      app.ontoolresult = (result) => { /* handle tool results */ };
    }
  });
}
```